Credit for reporting a vulnerability in Anthropic's Rust SDK is given in the security advisory, which Anthropic publishes on GitHub once a fix is available. The reporter's contribution is acknowledged there on the condition that the reporter gives permission. Anthropic sets this out under "Recognition" in the security policy of the Anthropic SDK for Rust, in the anthropics/anthropic-sdk-rust repository.